Samuel writes internal tools at a manufacturer that deploys Claude in Azure. He wants Claude to act on issues in his repository through that deployment, and he has been trying to work out the full endpoint address to put in the workflow.

The Claude Code GitHub Action running through Microsoft Foundry needs only the resource name. Claude Code builds the endpoint URL from `ANTHROPIC_FOUNDRY_RESOURCE`. The `azure/login@v2` step signs in with the client, tenant and subscription IDs stored as repository secrets, and `use_foundry: "true"` selects the provider:

```yaml
- name: Authenticate to Azure
  uses: azure/login@v2
  with:
    client-id: ${{ secrets.AZURE_CLIENT_ID }}
    tenant-id: ${{ secrets.AZURE_TENANT_ID }}
    subscription-id: ${{ secrets.AZURE_SUBSCRIPTION_ID }}

- uses: anthropics/claude-code-action@v1
  with:
    github_token: ${{ steps.app-token.outputs.token }}
    use_foundry: "true"
    claude_args: '--model claude-sonnet-5'
  env:
    ANTHROPIC_FOUNDRY_RESOURCE: your-resource-name
```

Samuel replaces `your-resource-name` with his Foundry resource name. The `github_token` comes from an earlier custom GitHub App token step.